**Users of our writing assistant type their own prompts to Claude. What's required to put Covered Models in it under Legacy ZDR?**

If they get open-ended responses, your assistant is a promptable offering, and your company has one route: accepting separate terms. The data retention exemption won't help, since it excludes products for outside users. After your Enterprise Frontier Safeguards (in beta) application is approved, the Verification Portal offers the separate terms once an organization is set to **Customer use**, a setting you can't undo yourself. They let the product use supported Covered Models, the models that require data retention, under Legacy zero data retention (Legacy ZDR). You must give that access only to eligible customers. Requesting it without the terms isn't possible for a company with a promptable offering.